# Two Kinds of "Parallel" in Claude Prompt Caching, Compared

Parallel tool calls and parallel requests sound similar, yet they affect Claude's prompt cache in opposite ways. The cache stores a prompt prefix up to a `cache_control` breakpoint so that later requests can read it.

| | Parallel tool calls in one turn | Parallel requests sent together |
|---|---|---|
| Limit involved | The 20-position lookback window | An entry still being written cannot be read |
| Effect | Harmless on the Claude API | Every request pays full price |

**Tool calls.** A breakpoint searches backward at most 20 positions for an earlier entry. On the Claude API, an unbroken run of `tool_use` blocks counts as one position, and an unbroken run of `tool_result` blocks counts as one more. Thirty file lookups issued in parallel therefore use little of the window. Long sequential tool loops, or turns with many text or image blocks, can add more than 20 positions. The next request then misses the cache silently. The remedy is an intermediate breakpoint every ~15 positions in long turns, or a marker on a block within 20 positions of the previous turn's last cached block.

**Requests.** When N requests with an identical prefix start at the same moment, none can use what the others are still writing, and the shared prefix saves nothing among them.

**Consequence for agent design.** Where input cost dominates a multi-agent workload, two layouts convert writes into reads: fewer parallel lanes over a byte-identical shared prefix, or one worker that makes N sequential passes. A team that moves to a single long-running worker should also count the positions that each turn adds, because long sequential loops are the ones that can overrun the lookback window.